Instructions kept deeper in a repository don't reach Claude Code at launch; they're picked up as Claude works. Once Claude uses the Read tool on a file inside a subdirectory, that folder's `AGENTS.md` is read, unless the folder contains its own `CLAUDE.md`, `.claude/CLAUDE.md`, or `CLAUDE.local.md`. What Claude does have from the beginning of the session is each `AGENTS.md` and `.claude/AGENTS.md` from the working directory upward. Both behaviors assume v2.1.277 or later and that none of those three `CLAUDE.md` files exists in the working directory or its parents.